**`AsyncStreamResponse.Handler` in the Anthropic Java SDK**

`AsyncStreamResponse.Handler<>` lets asynchronous auto-pagination in the Anthropic Java SDK react to errors and completion. Passed to `subscribe`, it overrides `onNext` for each item and `onComplete` for the end of the stream:

```java
CompletableFuture<BatchListPageAsync> pageFuture = client.async().messages().batches().list();

pageFuture.thenAccept(page -> page.autoPager().subscribe(new AsyncStreamResponse.Handler<>() {
    @Override
    public void onNext(MessageBatch batch) {
        System.out.println(batch);
    }

    @Override
    public void onComplete(Optional<Throwable> error) {
        if (error.isPresent()) {
            throw new RuntimeException(error.get());
        } else {
            System.out.println("No more!");
        }
    }
}));
```

The futures-based alternative chains `.subscribe(...).onCompleteFuture().whenComplete((unused, error) -> ...)`, where `error` is non-null on failure.